**Q: I run the Claude Agent SDK with `--bare`. I've heard the system prompt gets locked in on the first request by default, so that covers me too, right?**

Not in bare mode. The behavior you mean is system prompt recording: Claude Code records the prompt on a session's first request and reuses it until the session is compacted. Outside of cloud sessions, starting Claude Code in bare mode leaves recording off unless you set `snapshot: true`. That holds whether you pass `--bare` through `extraArgs` or set `CLAUDE_CODE_SIMPLE=1`.

To turn it on, set the field on the object form of the system prompt, shown here in TypeScript:

```typescript
systemPrompt: { type: "preset", preset: "claude_code", snapshot: true }
```

The `snapshot` field requires `@anthropic-ai/claude-agent-sdk` v0.3.257 or later, or `claude-agent-sdk` v0.2.153 or later for Python.